# Question and diagnosis: "My agent finished, but its notes were never saved"

**The question.** A developer runs long research sessions on Claude Managed Agents, each writing findings to a memory store. One session completed, yet nothing it wrote in its final hour is in the store, and the next session could not reference the store at all. A teardown script had run that afternoon and called `.archive()` on resources it considered stale.

**The diagnosis.** The script archived the memory store. Both symptoms follow from that. A session that is already underway keeps going after its store is archived, but its writes stop reaching the store. New sessions are unable to reference an archived store.

**Can it be reversed?** No. Archiving is permanent on every Managed Agents resource, with no unarchive. For a memory store the lasting effect is blocked writes. For an agent, environment, session, vault or credential the effect is that the resource becomes read-only.

**What to change.**

1. Remove `.archive()` from automatic teardown for sessions and for any production agent, environment, vault or memory store. Archive or delete only when the user explicitly asks.
2. Give future sessions a memory store that is not archived.
3. Reconcile the setup before creating the next session. Each action in the task needs a configured tool or MCP server, each MCP server needs a vault credential, each referenced file must be mounted and each host must be reachable. If the script removed anything else the task needs, an unchecked session would hit the gap mid-run, flail and give up.